**Q: I'm building an MCP client. I thought the human check in sampling only applied to the incoming request. Once the user approves it, I just pass the model's output straight to the server, right?**

Not quite. The Model Context Protocol (MCP, version 2026-07-28) describes a human-in-the-loop check at both ends of `sampling/createMessage`, the request a server uses to sample an LLM via the client. The client should inform the user before sampling begins, and it should inform the user again before returning the sampled message, the `CreateMessageResult`. That second notice lets the user inspect what the model produced and decide whether the server is allowed to see it. Approving the request is one decision, and releasing the response is another. Note that `CreateMessageResult` is deprecated as of protocol version 2026-07-28 (SEP-2577), remaining in the specification for at least twelve months.